About one year from the most recent entry is the typical range that a law clinic tool from Anthropic lists for filing for asylum, with the caution that exceptions exist. The cited authority is 8 USC § 1158(a)(2)(B). Because the rule is federal, it sits in the federal table rather than among the Illinois rows of `IL.md`, the plausibility-bands file in the Claude for Law School Clinics plugin, where it is labeled "Asylum one-year filing rule."